An instruction that tells a Claude coding agent to run the test suite after every edit leaves a countable trace: suite runs in the transcript. The same holds for instructions that demand a plan file, a forced reasoning block, capped or repeated reads, or narration phrases. Tallying those traces across existing transcripts, one instruction at a time, shows which parts of the scaffold the model acts on. This tally is called an engagement census, and it should be finished before the scaffold is cut to reduce cost.